**My understanding: inside our EFS workspace I can opt a batch of test calls out by pointing them at a model with no retention rule. Correct?**

No, the model choice doesn't opt anything out. Once Enterprise Frontier Safeguards (EFS) takes effect for a workspace on Claude Platform, it applies to each request in that workspace whichever model serves it, and models that don't require data retention are included.

To keep the test calls outside EFS, run them through a separate workspace where EFS isn't in effect, sending that workspace's Developer API key or workspace ID. If you need to create that workspace, doing so leaves your current workspaces and their keys as they are. EFS is in beta, and it doesn't change model behavior, API pricing or rate limits.